People who open the help chat of an online flower shop are frequently annoyed already, since a bouquet arrived late or wilted. The owner asks the developer whether the Claude chatbot calms them down or makes things worse. Scoring the mood of a whole transcript once doesn't say, because the customer started out upset.

Sentiment maintenance, one of the business-impact metrics for a Claude support chatbot, is built on a before-and-after comparison. It assesses Claude's ability to maintain or improve customer sentiment throughout a conversation. The developer runs a sentiment analysis tool at two points, the beginning and the end of each conversation, and compares the readings. A chat counts as a success when sentiment holds steady or rises. The aim is maintained or improved sentiment in 90 percent of interactions.